"Please send back the money for the second charge," writes a customer of a photo backup service. The developer, who routes tickets with `claude-haiku-5-5` on the Claude API, wants to see how such a message would travel through layered sorting before building it.

Anthropic's example hierarchy shows the path. A top-level classifier sorts tickets into "Technical Issues," "Billing Questions," and "General Inquiries." Each category has its own sub-classifier that refines the result. Billing Questions divides into Invoice Clarification, Payment Processing and Refund Requests. Technical Issues includes Software Installation, Hardware Troubleshooting and Network Connectivity. General Inquiries includes Product Information, Order Status and Partnership Opportunities.

This customer's message belongs under Billing Questions and then Refund Requests. A hierarchy like this is worth considering at 20 or more intent categories, and its multiple classifiers can increase latency.